**Q: My slash command has no frontmatter at all. I assume the validate-command.sh example will reject it?**

It won't reject it for that. The `validate-command.sh` example in the testing guide of the command-development skill (plugin-dev plugin, Anthropic's claude-plugins-official repository) checks YAML frontmatter only when the file's first line starts with `---`. In that case it requires exactly 2 `---` markers in the first 50 lines:

```bash
if head -n 1 "$COMMAND_FILE" | grep -q "^---"; then
  MARKERS=$(head -n 50 "$COMMAND_FILE" | grep -c "^---")
  if [ "$MARKERS" -ne 2 ]; then
    echo "ERROR: Invalid YAML frontmatter (need exactly 2 '---' markers)"
    exit 1
  fi
fi
```

Separately, the script exits with status 1 if the Claude Code command file doesn't exist, lacks a `.md` extension or is empty.